`limits` is the body parameter of Set Workspace Rate Limits, the Claude API's beta organization endpoint for workspace rate-limit overrides. It is an array of `BetaWorkspaceRateLimitUpdateValue` objects. Every object carries a `type`, which names the rate limiter, and a `value`. The array needs at least 1 item and accepts no more than 16. A body with a single item looks like this:

```json
{"limits": [{"type": "fast_itpmca", "value": 0}]}
```